Staging and production behave differently at a car wash franchise, and the developer cannot say whether both run the same build of the software that links Claude Enterprise to the membership MCP server. His deployment notes say only "installed in spring."

That software is the tunnel stack for MCP tunnels in Claude Enterprise. Anthropic identifies every release of the stack by a version and by digests, so those are the values to record for each environment and to compare with Anthropic's list of releases.

When he upgrades, two sets of outbound connections matter, both on TCP port 443. Helm, cluster nodes, and Docker reach `us-docker.pkg.dev`, or his own registry mirror, during an install or upgrade. The cosign tool reaches `us-docker.pkg.dev` and `tuf-repo-cdn.sigstore.dev` for verification before an install or upgrade.